**Isn't the extra `tasks/result` call in MCP's SEP-2322 wasteful?**

*I've built polling APIs for years, and I'd have returned the input requests along with the status. Why two calls?*

The authors of SEP-2322, the Model Context Protocol proposal on multi round-trip requests created 2026-02-03, considered putting the input requests in the `tasks/get` response. They kept them apart in deference to implementations that run task state and the actual tool implementation on separate infrastructure. The aim is for `tasks/get` to have a consistent latency profile whatever state the task is in. A client therefore sees the `input_required` status first and fetches the requests through `tasks/result`. The authors acknowledged that this costs one more round-trip to the server and noted that it could be optimized later if it becomes a problem.